**What does Anthropic's AI readiness matrix measure?**

Eight dimensions. The organizational readiness assessment matrix in Anthropic's Enterprise AI Transformation Guide scores an organization on:

1. Executive commitment
2. Data infrastructure
3. Technical capabilities
4. Change management
5. Cross-functional collaboration
6. AI/ML maturity
7. Risk and compliance
8. Budget and resources

The list covers leadership, people and funding as well as technology. An organization gives itself a score from 1 to 6 on each dimension before its first few AI pilots, and the total, between 8 and 48 points, determines which transformation path the guide recommends.